A support lead reviewing an automatically routed ticket may want the reasoning behind its category. With many traditional machine learning models there is little insight to be had into how the decision was reached. A short account of each classification changes the picture, because the team gains grounds to trust the automated routing and finds it easier to make adjustments where they are needed. Claude can give such a short explanation for every ticket it classifies.